**Q: My `~/.ssh/config` has a `LocalForward` for a database port, plus a `RemoteCommand`. Both work in my terminal, but Claude Desktop's remote session ignores them. Would switching SSH clients help?**

No, this holds for both the device's OpenSSH client and the app's built-in client. The connection that carries a Claude Desktop SSH remote session keeps certain settings off no matter what the host's entry says. The forwarding group is `ForwardAgent`, `ForwardX11`, `Tunnel`, `LocalForward`, `RemoteForward` and `DynamicForward`. The command group is `RemoteCommand` and `LocalCommand`. One version exception concerns the session's terminal, which sometimes runs a separate `ssh`: before Claude Desktop 4.16336.0, that `ssh` applies the entry's forwarding settings and `LocalCommand`, while later versions leave them off there too.